**My Claude Managed Agents webhook is arriving, which is great, but there's no session object in it. What am I supposed to do with it, and what should my handler respond with?**

Parse the body, branch on `data.type`, and retrieve the resource by the ID in `data.id`. Claude Managed Agents webhooks (beta) send the event type and ID instead of the full object. In Python, with `client` as an `anthropic.Anthropic()` instance, `event` as the result of `client.beta.webhooks.unwrap()`, and `notify_user` as your own function:

```python
if event.data.type == "session.status_idled":
    session = client.beta.sessions.retrieve(event.data.id)
    notify_user(session)
return "", 204
```

Any `2xx` status acknowledges the event, so 200 and 204 both work. Every other response counts against the endpoint. A `3xx` disables it immediately because redirects are never followed, while other failures lead to a retry.